**Security already signed off on Claude chat for us. Does the unified Claude Enterprise experience throw out those controls or change how our data is handled?**

It builds on them. For organizations that have already approved Claude chat, the unified Claude experience, which joins chat and Claude Cowork, uses the enterprise controls already in place, including single sign-on (SSO) and the Compliance API. On data handling, Anthropic states that it still encrypts data both in transit and at rest, and that it doesn't use the data for model training by default. Keep the "by default" qualifier in mind when you describe the training policy to your security reviewers.